**Comparison: `"error"` and `"drop_block"` as diagnostic instruments**

On the Claude API, `thinking.block_binding.prefix_mismatch_behavior` decides what happens when a thinking block fails the prefix check, the test that content before the block is unchanged since Claude produced it. It requires the beta header `thinking-binding-controls-2026-08-01`. Each value reveals something different.

Consider three turns with `claude-opus-5-6` and adaptive thinking, where a `system` prompt appears only on request three.

| Setting | Result of request three |
|---|---|
| `"drop_block"` | It succeeds, and `input_transformations` lists `thinking_dropped` entries with reason `prefix_binding_mismatch` at `messages.1.content.0` and `messages.3.content.0` (fewer if a turn had no thinking). |
| `"error"` | It returns a 400 error: "The block is bound to a different conversation." |

`"drop_block"` shows how far the damage reaches, since it lists every invalid block instead of stopping at the first. Its entries don't describe the change.

`"error"` can describe it. A developer who has a mismatch entry and no request logs can send the request again with `"error"` and read the sentence naming what differs. That sentence is not guaranteed, and its wording can change, so code shouldn't match on it.

Sometimes neither instrument gives the answer. A 400 error that names no change means comparing the requests by hand. One cause to check is a compaction block sent while the messages it summarizes are still in the history. If a mismatch entry persists although `system`, `tools`, and `messages` look the same, consider a URL for an image or document whose content has since changed, an MCP server offering a different tool list, or a thinking block that was omitted, relocated, or restored.